An infrastructure engineer runs everything on Amazon Web Services (AWS) and would prefer to add a language model without leaving that environment or giving up his monitoring tools. Braintrust, an AI-powered recruiting platform, was in that position, and Anthropic's case study records how it went. Emma Teng, Head of AI and Data at Braintrust, said: "Our overall tech stack is in the AWS environment. So being able to access Claude models in Amazon Bedrock was a great advantage." The existing AWS infrastructure was one reason Claude suited the company. The Braintrust team found Claude easy to deploy, and it used AWS tools like CloudWatch for monitoring and troubleshooting. For the engineer, Braintrust's route was Claude models reached in Amazon Bedrock, with familiar AWS tooling to watch over them.